**Claude is calling my `get_weather` tool in a streamed response and I'm seeing `"{\"location\": \"San Fra"`. Did the connection drop mid-city?**

No, that is the normal format. The Claude Messages API streams the input of a `tool_use` block, the block in which Claude requests a tool call, as partial JSON strings. Each piece sits in the `partial_json` field of an `input_json_delta` delta:

```json
{"type": "content_block_delta", "index": 1, "delta": {"type": "input_json_delta", "partial_json": "{\"location\": \"San Fra"}}
```

A fragment like this one isn't a complete object and can stop in the middle of a value. The remainder follows in later deltas with the same `index`, up to that block's `content_block_stop` event.